The Crossbeam plugin for Claude lists `invite_wishlist_companies` and `open_wishlist_invite_picker` among its tools in the Claude marketplace. They sit alongside `get_partner_wishlist`, the third tool with "wishlist" in its name. The plugin also includes `search_crossbeam_knowledge`, which is the only one of its 16 tools whose name begins with `search`.